**Should my Agent Skill list every library that could do the job?**

*I'm new to writing Skills and wanted to give Claude flexibility, so my PDF instructions say "You can use pypdf, or pdfplumber, or PyMuPDF, or pdf2image, or..." Is more choice better?*

A list like that is confusing. An Agent Skill's instructions shouldn't present multiple approaches unless it's necessary. Name one default, then add an escape hatch, meaning an alternative tied to a specific case where the default doesn't fit:

````markdown
Use pdfplumber for text extraction:
```python
import pdfplumber
```

For scanned PDFs requiring OCR, use pdf2image with pytesseract instead.
````

Claude now has a clear starting point, pdfplumber, and one stated condition for switching: scanned PDFs that need OCR go to pdf2image with pytesseract.